**Every Admin API walkthrough I've followed assumes a Console admin with an `sk-ant-admin...` key or an `org:admin` login. Our organization is Claude Enterprise on claude.ai. What's our equivalent?**

An Enterprise Admin API key, created in claude.ai. The Console Admin API key and the `org:admin` sign-in are what admins of Claude Console organizations use, and a Claude Enterprise organization uses its own key type in their place.

Expect a different set of endpoints as well. Of the core Admin API resources, only members, invites, and organization info (`/v1/organizations/me`) apply to Enterprise organizations. They can also call Enterprise-only endpoints such as groups, custom-role reads, the Spend Limits API, and the Plugins API.